Reusing resolution language that has already been approved for the same type of action is possible in Anthropic's corporate-legal plugin (claude-for-legal repository) when executed written consents are stored in one place. During the cold-start interview the user names that location: a folder path, or a Google Drive, SharePoint or Box location. The nearest prior consent found there at runtime becomes the basis for substance as well as format. If no such store exists, 3–5 uploaded consents teach the format, and precedent search stays unavailable until one is created. The skill doing this search is `/written-consent`.